**Logging `input_transformations` to find harness edits**

`input_transformations` is what to log when checking whether an agent harness edits conversation history with Claude Fable 5.1. Run a session on the Claude API with `thinking.block_binding.prefix_mismatch_behavior` set to `"drop_block"`, which requires the `thinking-binding-controls-2026-08-01` beta header, and log `input_transformations`. With that value, the API drops thinking blocks that fail the prefix check, meaning content before them changed. A second method is to capture the exact requests the harness sends over a few normal turns and confirm that consecutive requests are the same up to the appended turns.